Every Monday, a market analyst named Hana opens a dozen supplier web pages, copies their text, trims the menus and footers by hand, and pastes the result into a chat with a language model. She would like the model to pull in the pages itself, in a form it can work with.

The Fetch server handles this. It is one of the current official reference servers for the Model Context Protocol (MCP), whose servers let Large Language Models (LLMs) securely access tools and data sources. Fetch retrieves web content and converts it for efficient LLM usage, covering both steps Hana has been doing manually. Its code is at https://github.com/modelcontextprotocol/servers/tree/main/src/fetch. To use it with Claude, she adds it to her configuration as an entry under the `mcpServers` key.